# Decision record: evaluating a computer-use agent that books meeting rooms

**Context.** Our Claude agent reserves rooms in an internal booking system and takes screenshots as it works. We are building its eval with the claude-api skill and have the full viewer available.

**Options for invoking the app.** A runner has three choices, and the rule is to take whichever sits nearest to production while remaining safe to repeat N times in a row.

1. *Call the real entry point.* Rejected, because repeated runs would reserve rooms under real employees' names.
2. *Hit the production endpoint with test or mock user IDs.* The real code path runs, and every booking is attributed to a test account, which keeps it isolated and easy to remove.
3. *Call a thin test-mode wrapper.* It would mock only what touches production, such as DB writes, outbound emails and external side effects, and leave the remaining code real. This is our fallback.

**Decision.** Option 2. A test account's bookings are harmless to repeat and need no stubs.

**Recording the evidence.** We will build no screenshot gallery. The full viewer ships with rendering for computer-use screenshots, and the runner merely fills the attachment slot on the relevant turn.

The agent also generates an HTML confirmation card. Under the "one slot per artifact" rule, the card enters `Turn.attachments` a single time. We will not save a second copy as a screenshot, and we will not count on a fenced `html` block in the reply text. Such blocks (`html`, `svg`, `json`) in an assistant turn's `content` normally gain a "> Render" toggle, but the viewer suppresses it once the turn has attachments.